**Q: My projects live in my Windows user folder, which srt's profile grant doesn't list. So they're blocked outright and I have to move them?**

No move is needed. In Anthropic Sandbox Runtime on Windows (alpha), the profile grant gives sandboxed commands read access to a list of per-user tool directories. Directories missing from that list, such as your documents, your projects, `%APPDATA%\Code` and `%APPDATA%\Anthropic`, are not readable through the grant, but they are not denied either; most get no entry at all. A session that needs one names it in `filesystem.allowRead` or uses it as its working directory, just as it would for a directory outside the profile.